Work that once took weeks or even months now takes days, and the team could test bold ideas and keep up with new trends. That account of using Sett's AI-built playable ads appears in Anthropic's Sett case study and comes from Papaya, one of Sett's customers, through its Performance Lead, Daniel Fridman.